**Fetching Redshift results as CSV**

To receive CSV text instead of the default `JSON` format from the Amazon Redshift Data API, a statement is submitted with this field:

```json
"ResultFormat": "CSV"
```

The rows then arrive in `Records` as `{"CSVRecords": "<csv text>"}` chunks of roughly 1 MB, with a page holding at most 15 MB and `NextToken` leading to the remainder; the response repeats `"ResultFormat": "CSV"` at its top level. Although the request matches that of `GetStatementResult`, such results must be fetched with `GetStatementResultV2`, as the redshift plugin in Anthropic's claude-tag-plugins repository specifies.